Rumors were going around a support floor that an automated assistant was coming, and one agent with six years on the team asked his manager whether he should start looking for another job. One vendor's view appears in Anthropic's customer case study on Intercom, whose AI agent Fin is powered by Claude and answers customer questions. Fergal Reid, VP of AI at Intercom, said: "When people deploy Fin, they don't do layoffs. Instead, the customer service team moves up the value chain, doing things they couldn't do before." Moving up the value chain here means that Fin takes routine inquiries while people shift to more strategic work. Reid also described seeing people "deploy Fin and switch roles." These statements are Reid's account of what Intercom had observed among companies that deployed Fin.